An industry analyst is building a table of how many staff the big consulting and IT services firms have pledged to certify on Claude. According to Anthropic's July 23, 2026 announcement, the Global Premier partners, the top tier of the Claude Partner Network, were certifying in the largest cohorts. Accenture committed to 50,000 certified professionals across foundational, technical and specialized tracks. PwC was to certify 30,000. Capgemini, DXC and UST each had a figure of 20,000, with UST's spanning roles from architects and engineers to consultants and industry specialists. Deloitte and KPMG were to certify 15,000 each. Cognizant was to certify 10,000 developers and engineers, and Infosys and TCS each committed to 10,000. The analyst should label these as commitments and plans, not completed certifications.